**Claude Code at Travelers: what is it used for?**

According to Anthropic's case study on Travelers, Claude Code advances modern engineering practices at the company. The practices it names are code generation and analysis, documentation, and testing. The list is introduced with "including," so these are given as examples. This use fits within Travelers' wider effort, described in the same case study, to integrate AI across the software development lifecycle from discovery and design through build, test and deployment. The case study also reports that Travelers teams are writing more code, committing it more frequently and merging it faster.